**Came back to a Claude Managed Agents session after six weeks. The reports it had generated are gone from the filesystem. Can I get them back?**

If they existed only in the sandbox, no. Sandbox state, which covers files, installed tools, and so on, becomes unrecoverable 30 days after the sandbox was created. A session resumed after that point starts from a fresh sandbox, which is what you are seeing. Activity in the meantime would not have moved the deadline.

The conversation history is a separate matter, and it remains until you delete the session. For future work that depends on sandbox contents, have the agent write important artifacts, such as those reports, to outputs before the 30-day window ends. This behavior is part of the Managed Agents beta.